**Briefing: keeping analytics current with Product Tracking Skills**

*Subject.* This briefing covers how Product Tracking Skills, a Claude marketplace plugin for product analytics instrumentation, handles change after the first round of tracking is in place.

*What the plugin contains.* It adds seven slash-command skills plus one watchdog agent that works in the background. One of the skills and the agent are the parts concerned with a product that keeps changing.

*The skill you invoke.* When a feature ships, or when an existing feature changes, run `/product-tracking-instrument-new-feature`. It updates the tracking plan to reflect that feature.

*The agent that runs in the background.* The tracking watchdog monitors your commits. Where it finds a gap in telemetry coverage, it flags the gap automatically. Its purpose is to keep the analytics in sync with the product.

*How the two differ.* The skill is a command that someone uses at the time a feature ships or changes, and its result is a revised tracking plan. The watchdog's role is to watch commits and raise flags.

*Where the results live.* The plugin keeps all of its artifacts in a `.telemetry/` directory. That location is meant for version control, so the artifacts are versioned alongside the code.